A developer who moves a history-rewriting application from Claude Haiku 5.5 to Claude Fable 5.1 should consult the documented outcome for the new model, since results are given model by model. Both have preserved thinking on the Claude API: a `thinking` block sent back must match the conversation that produced it, or the reasoning after the edit is dropped or the request fails. This comparison is called the prefix check, and the names to know when working with it are `input_transformations` and `prefix_mismatch_behavior`.